**Q: People on my team keep mentioning "hooks" in Claude Code. What are they?**

A hook is a command that Claude Code runs at a specific point in its lifecycle, for example just before a tool call, just after one, or when Claude finishes responding. You decide which point and which command.

What sets hooks apart from other ways of steering Claude Code is that they are deterministic. Once a hook is configured for a given point, it always runs when that point is reached. It does not depend on Claude remembering an instruction or judging that the moment is right. Teams use hooks for that reason whenever a step has to be dependable.